A sprint ticket for an apartment-intercom concierge app says to adopt a Claude feature that another team already uses. Both teams are on Google Cloud, and the ticket's author takes that as proof the feature is available.

It is not proof, because Google Cloud has two offerings: Claude Models on Google Cloud (Anthropic managed) and Claude Models on Google Cloud (Google managed). Each documents its feature support separately, and the other team may be on the other one.

For a single feature, the quickest check is to find that feature's page in the Features overview and read its **Availability** section, which names each offering that supports it. The developer confirms that the concierge app's own offering is listed before estimating the ticket. For a wider survey, the feature support section on each offering's page is the place to look.